**When I write the instructions inside a Claude Code plugin skill, should I say "Claude should do X" or "you can do X"?**

Neither. The skill-development skill in Anthropic's plugin-dev toolkit for Claude Code asks for objective, instructional language that focuses on what to do and leaves out who should do it. It marks this style as correct:

```
Parse the frontmatter using sed.
Extract fields with grep.
Validate values before use.
```

These lines are marked incorrect:

```
You can parse the frontmatter...
Claude should extract fields...
The user might validate values...
```

Each incorrect line names an actor (you, Claude or the user). Each correct line opens with the verb and states the action.